A bike-share operator's fleet-rebalancing agent sends its model calls to Amazon Bedrock, and the developer notices that they land in a different AWS Region on staging than on a laptop. Nobody ever named a Region in the settings of the self-hosted Claude Managed Agents server. Without one, the `bedrock` provider uses whichever Region the AWS SDK's default chain finds, which explains the mismatch.

`inference.region` (`CMA_INFERENCE__REGION`) fixes the choice in the YAML settings file:

```yaml
inference:
  provider: bedrock
  region: <aws-region>
```

The setting has no default and applies only to `bedrock` and `vertex`. It is optional with `bedrock`. With `vertex` it holds the location in Google Cloud's Agent Platform and is required, so an operator moving this agent to Google Cloud would have to supply a location.